Repeats are normal when polling for Safety Cases with the beta Safety Cases API in Anthropic's Compliance API. Results reach slightly further back than the timestamp you send, so consecutive runs can overlap. A case also reappears later if it closes or if Anthropic issues a Safety Notice (a message about it). A job that inserts each result as a new row would collect duplicates. To keep one current copy per case, look up the stored record and update it, matching on the Safety Case's `id`.